**The connect token definitely belongs to this tunnel, yet the tunnel client still reports `invalid credential`. What else triggers that on a Claude Enterprise MCP tunnel?**

Four other causes are worth checking:

* **Wrong tunnel ID:** Compare yours with the tunnel's page in claude.ai, and correct it if the two differ.
* **Archived tunnel:** Archiving can't be undone, so create a new tunnel with the Helm or Docker Compose setup.
* **Research preview tunnel for chart 2 or earlier:** It's marked "This is a beta tunnel". Follow **Upgrading from research preview**.
* **Plan or compliance configuration:** If either one rules out tunnels, contact your Anthropic account team.